A wedding-invitation designer lets freelancers maintain the packages that Claude uses for layouts. The developer blocked their permission to delete, expecting nothing could be removed, and then a single revision disappeared.

On Claude Platform on AWS, AWS IAM treats a skill and its versions differently. `DeleteSkill` authorizes removing a whole skill (`DELETE /v1/skills/{id}`). Removing one version (`DELETE /v1/skills/{id}/versions/{version}`) falls under `UpdateSkill`, which the freelancers hold. Creation divides the same way: `CreateSkill` covers `POST /v1/skills`, while adding a version with `POST /v1/skills/{id}/versions` needs `UpdateSkill`.

A role with `aws-external-anthropic:UpdateSkill` can therefore both add and remove versions, because both routes map to that one action. To stop freelancers from removing versions, the developer withholds `UpdateSkill` from them and publishes new versions through a role that the studio controls.